Status codes 400 and 404 point to different problems on a Claude Managed Agents (beta) preview stream, the kind opened with `event_deltas[]` to render text during generation.

| Status | Meaning |
| --- | --- |
| 400 naming `event_deltas` | Only `agent.message` and `agent.thinking` are accepted values. |
| 404 on the stream URL | The path is wrong, an ID is wrong, or the request has no managed-agents beta header at all. |

With a 400, check the requested event types. With a 404, check the URL and the header.